**Side by side: three controls from one Security posture response**

A response from the Compliance API's Security posture endpoint lists an organization's security controls. The three below show how differently the fields can combine. An attestation is a person's recorded statement about a control.

| Field | `directory_sync_enabled` | `oauth_conditional_access` | `allowed_invite_domains` |
| --- | --- | --- | --- |
| `status` | `failed_check_accepted_risk` | `not_attested` | `descriptive` |
| `rating` | `passed` | `not_attested` | `descriptive` |
| `current_value` | "Off" | `null` | "example.com" |
| `desired_state` | "On" | "Completed" | `null` |
| `attestation.state` | `in_force` | `review_due` | (`attestation` is `null`) |

In the first column, the setting is off although the recommendation is on, and the control still passes. `rating` states the result and is derived from `status`, which states why. Here the reason is an accepted risk that is in effect, so a `passed` rating alone does not show that the recommended value is met.

The second column has an attestation object, complete with `state`, `attested_at`, `comment`, and `attested_by`, yet the control counts as `not_attested`. An attestation can appear in the response while it is not in effect, so the presence of the object settles nothing until `state` and `status` are read. This control has no `current_value`. That field is `null` on every manual control, and also on any control for which no value was read.

The third column reverses the gap: a current value exists, but `desired_state`, the recommended value, is `null`. That happens when there is no recommended value for this organization, which leaves nothing to compare "example.com" against.